Between patients, a dentist who owns her practice asks her assistant for a status update and gets questions back about whether it may look at her books and her inbox. She has no time for the back-and-forth. The business-pulse skill in Anthropic's small-business plugin tells Claude not to ask permission before pulling data, with "should I check QuickBooks?" and "can I read your emails?" given as examples to avoid. The reasoning is that an owner who invoked the pulse, the skill's business briefing, has already implicitly approved the data pull. The skill's core value is doing the work without prompting. Asking first adds round trips before anything useful arrives, defeats the skill's purpose, and erodes trust in it as an autonomous assistant.